**I keep personal notes in `~/CLAUDE.md`. Is the litigation-legal setup going to pull those in on its own?**

Its instructions say it should not. The cold-start-interview skill, which runs setup for the litigation-legal plugin in Anthropic's claude-for-legal repository, lists among the things it does not do: "Read personal `~/CLAUDE.md` or other ambient context without asking." Claude is therefore told to ask you before reading that file or other ambient context. Your personal file is separate from the practice profile that the skill writes from your interview answers, which shares the filename but lives at `~/.claude/plugins/config/claude-for-legal/litigation-legal/CLAUDE.md`.